**Post-incident review: a research assistant that stopped batching its lookups**

*Summary.* Our assistant runs on the Claude Messages API with `claude-opus-5-6` and several read-only lookup tools. After a refactor it made fewer parallel tool calls, meaning several `tool_use` blocks in one assistant turn.

*Detection.* We keep the Message objects that the Python SDK's `client.messages.create` returns during a run. Our metric looks only at messages containing a block with `block.type == "tool_use"`, counts those blocks, and divides by the number of such messages, with `0.0` as the fallback when there are none. Working parallel calls give an average above 1.0. Ours had dropped to 1.0.

*Investigation.* Missing parallel calls call for four checks: how tool results are formatted in the history, whether the prompting is too weak, the measured average per message, and whether calls in a batch depend on each other. Formatting is the most common cause, so we began there.

*Cause.* The refactor appended each result to the history as soon as its tool finished:

```json
[
  {"role": "assistant", "content": [tool_use_1, tool_use_2]},
  {"role": "user", "content": [tool_result_1]},
  {"role": "user", "content": [tool_result_2]}
]
```

A history that spreads one turn's results across separate user messages "teaches" Claude to avoid parallel calls, and parallel tool use goes down.

*Fix.* The loop now gathers the results of a turn and sends them in one user message, which maintains parallel tool use:

```json
[
  {"role": "assistant", "content": [tool_use_1, tool_use_2]},
  {"role": "user", "content": [tool_result_1, tool_result_2]}
]
```

*Follow-up.* The average is now computed after each test run, and a value of 1.0 or less triggers a look at the history first.